**Giving Claude Desktop secure access without remote infrastructure**

A person may want Claude Desktop to work securely with files on their computer, a company's internal systems or their own personal tools, and may want this without standing up remote infrastructure. The answer is to run a Model Context Protocol (MCP) server locally, on that person's machine. Claude Desktop's installable package for doing so is called a desktop extension.